# Helm and Docker Compose side by side: replacing a setup-created MCP tunnel CA

When a Claude Enterprise MCP tunnel was deployed with no certificate supplied, its setup component created the certificate authority (CA). Setup keeps a stored CA on later runs, so a new one appears only after the old one is deleted. This procedure is wrong for Helm values that set `caSecret` or `serverCertSecret`; those installs have their own procedures.

Both platforms share one opening sequence, begun once the tunnel has room for another CA: record the old CA's fingerprint, obtain a setup token that an Owner creates under **Setup tokens**, delete the stored CA, run setup, then verify and serve the new certificate. Helm work happens in the cluster, and Docker Compose work on the first host.

**Deletion.** It can't be undone on either platform, and the server certificate can't be renewed until setup passes, so setup follows at once. Helm clears four keys in a Secret, while Compose removes two files:

```bash
# Helm
kubectl -n mcp-tunnel patch secret mcp-tunnel \
  -p '{"data":{"ca.crt":null,"ca.key":null,"ca-pending.crt":null,"ca-pending.key":null}}'

# Docker Compose
sudo rm data/ca.crt data/ca.key
```

**Running setup on Helm.** Run `helm upgrade` at the recorded chart version and digest with no further edit, or start a manual sync on Argo CD. The token comes from the `tunnel-setup` Secret. Afterward, check `rollout status deployment/mcp-tunnel` and the pods labeled `app.kubernetes.io/component=gateway`.

**Running setup on Compose.** The token travels in an exported `API_TOKEN` variable:

```bash
docker compose run --rm -T -e API_TOKEN setup </dev/null
```

Its log ends with `init completed successfully`. Compose also has a precondition: the `setup` service and `.env` match the reference deployment, apart from your own values, forward proxy lines and any `COMPOSE_PROJECT_NAME` line.